Input tokens and output tokens are tallied independently when the Claude API checks how quickly an organization's usage is growing. The check also treats speeds independently: fast mode requests, which set `speed: "fast"`, are measured against different caps than standard-speed requests to the same model. No model can be assumed exempt, since the caps can apply to any of them. These growth caps are called ramp limits.